A Java engineer on a parking-permit portal streams Claude's JSON answers to the browser and wants to log why an occasional answer breaks off. She looks in `stop_details` for an explanation and finds `Optional.empty()`.

That is expected when the stop reason is `schema_enforcement_failed`, which models later than Claude 5.5 can return if a structured outputs response (one meant to follow a JSON schema) doesn't match. On the Claude API, `stop_details` carries nothing for it: `null` in the response, `None` in Python, `nil` in Ruby and `Optional.empty()` in Java. The signal is `stop_reason` itself. On a stream, the `message_delta` event carries that stop reason, so her handler should read it there.

Two streams end differently. An Amazon Bedrock stream ends with an error, and a message thread stream that already sent part of a strict tool call ends with an `error` event.